Under `{"type": "mention_only"}`, a `reply_mode` value in the Claude Tag API, Claude replies in a Slack channel when a person @-mentions it. The mode has two exceptions. Claude can post without a mention in a thread that it has already joined. In a code channel, meaning a channel started from another channel, it also answers a person's messages that contain no mention. The Claude Tag API is a beta restricted to Claude Enterprise organizations.